**Checking the files after Claude's interview**

The lesson "Let Claude interview you," in Claude Academy's AI Fluency for Scientists (beta), tells learners to open and read the context files Claude has filled in and not to rely on the summary in the chat. On a computer, use Finder (Mac) or File Explorer (Windows) and double-click each file. In a cloud drive such as Google Drive, open the drive in a browser and click each file. If the folder can't be found, ask:

```
Where exactly did you save my files? Give me the full location.
```